**Worked example: two flagged bills, from tolerance to message**

This walk-through uses two illustrative bills from the ap-processor skill in Anthropic's small-business plugin. The skill tells Claude to ask the owner for matching tolerances a single time and remember them. Here the owner has no policy, so the skill's defaults govern: price variance above 2% or USD 25 per line (whichever is larger), any quantity overage, freight and fuel surcharges above USD 50 that are not on the purchase order (PO), and total variance above 1% of PO value.

*Step 1: test the bills.* A Ferguson invoice charges USD 1,240 per unit for two units ordered at USD 1,160, which is past the price tolerance. A Johnstone invoice bills 12 filters when 8 were received, and any overage is flagged.

*Step 2: word each exception.* The skill requires the vendor, the invoice number, both numbers and the dollar impact, on the grounds that vague exceptions get ignored. Its wordings are:

> Ferguson inv 88231, line 2: billed USD 1,240 per unit, PO says USD 1,160. Two units. USD 160 over.

> Johnstone inv 4471: billed 12 filters, receiving ticket shows 8. USD 84 over. Nothing was signed for the other 4.

*Step 3: sort before presenting.* Whether to accept Ferguson's price increase belongs to the owner, who also decides coding questions and whether to short-pay. The filter shortage is a quantity short, which the vendor must answer, along with missing invoices and charges for undelivered goods. Neither bill reaches the bookkeeper's bucket, which holds prior-period corrections and anything already closed.

*Step 4: draft, then wait.* Claude drafts the message to Johnstone, and it is not sent without approval. How a dispute affects a scheduled payment is covered in the skill's `payment_run.md` reference.